# Blocking a synced skill however it reaches a Claude Code session

A skill synced from claude.ai can appear in Claude Code as the synced skill or as a plugin that Claude Desktop delivers to the session. Denying it under one name extends to the other form. For a skill called `deploy`, writing the plugin form in a `deny` rule stops the synced skill too, and writing the synced name stops the plugin delivery too:

```text
# Synced name
Skill(anthropic-skills:deploy)

# Plugin form
Skill(deploy:deploy)
```